"Which docks should the rebalancing truck visit first?" is the daily question in a bike-share operator's dashboard. The station tool returns a full status record for every dock in the city, and the developer has been adding special-case trimming code for each new way the question gets asked.

Programmatic tool calling (PTC) on the Claude API lets Claude write that logic itself. Claude composes its tool calls into a script that runs in the code execution container, and tool results return to the script. The script processes them with normal control flow: loops, filters and branches. Here it can loop over districts, filter for empty or full docks, and branch to fetch more detail only for the urgent ones. The large intermediate results are cut down in code before anything reaches Claude's context window.